`communications-brief` is a skill included in the RingCentral plugin for Claude. It produces a RingEX Phone communications brief drawn from six kinds of data: recent calls, SMS, voicemail, contacts, presence and message-store data. The user chooses the time window that the brief covers, with options such as the last 24 hours, the last 3 days or the last week.